To read custom roles in a Claude Enterprise organization through the Anthropic SDK's `client.beta.organization` endpoints, the calling key needs the scope `read:members`. The same pattern applies across `.analytics` (the Claude Enterprise Analytics API), `.rbac_groups`, `.rbac_roles` and `.spend_limits`: the key must carry matching scopes. An `sk-ant-admin` key is the wrong credential for a Claude Enterprise organization here. The right one is a scoped key, made in claude.ai by the primary owner.